**Custom OIDC** is the option to select when connecting an Okta workload to the Claude API through Workload Identity Federation. It is reached in the Claude Console from the Workload identity page (`platform.claude.com/keys/workload-identity`) by clicking **Connect workload**. The wizard that follows registers the issuer, creates a service account and creates a federation rule. Sending the same values to the Admin API is an alternative to entering them in the wizard.